**Project ID present, tag value missing**

*Some rows in my Usage and Cost Analytics API report name a project but have no tag value. What do they mean, and can I list just the untagged spend?*

Such a row holds usage in a project that had no value for that tag at the time of the usage. An upgraded project whose tags weren't copied is one example. To see only rows lacking a tag value, filter for usage with no value.

Timing can matter as well. If you changed a project's tag recently and the report shows the previous value or none, check it again later. All of this applies to reports by project and project tag, in beta with the header `analytics-usage-cost-2026-08-24`.